# Decision guide: which slash command, and where, with Claude Code background sessions

Background sessions are Claude Code conversations that keep running without a terminal and are listed in agent view (`claude agents`, research preview). Attaching to one means entering its full conversation from a terminal. The right command depends on your goal, your version and whether anyone is attached.

**You want a second session that carries the current conversation.** Use `/fork` in an interactive session. From v2.1.212 it copied the conversation into a new background session and left the original running.

**You want a forked subagent.** Use `/subtask`, which took over that behavior from `/fork` in v2.1.212. The exception is a setup with agent view turned off, where `/fork` went on producing the forked subagent.

**You want an earlier session back.** Type `/resume` with no arguments in agent view. v2.1.212 made this open a picker of past sessions, limited to the repository you opened agent view from.

**You want `/install-github-app`, the `/mcp` settings list or an MCP authentication action in a background session.** Attach first. The releases behaved as follows:

| Versions | Terminal attached | Nobody attached |
|---|---|---|
| v2.1.208 through v2.1.212 | Refused | Refused |
| v2.1.213 through v2.1.215 | Worked | Refused; v2.1.213 added a message to attach and run the command again |
| v2.1.216 | Worked | `/install-github-app` and the `/mcp` settings list put the session under `Needs input` |

The `Needs input` row added in v2.1.216 named the command that was waiting, and attaching and re-running that command continued it. That change covered `/install-github-app` and the `/mcp` settings list; it did not name the MCP authentication actions.